Mateo has been signed in to Claude Code for months and now wants to move over to his employer's Amazon Bedrock account. Running `claude` takes him directly to the chat prompt, with no login screen, and when he scrolls through the command menu he finds nothing about Bedrock.

The command he needs is `/setup-bedrock`. It opens the Amazon Bedrock wizard for someone who is already signed in and looking at the chat prompt. The menu doesn't list it because Claude Code hides `/setup-bedrock` from the command menu until the environment variable `CLAUDE_CODE_USE_BEDROCK=1` is set. The command still works in the meantime, as long as he types it in full:

```text
/setup-bedrock
```

The wizard then asks how he authenticates to AWS and which region he uses, checks which Claude models his account can invoke, and lets him pin them.